On a Windows device that Claude Desktop recognizes as organization-managed, Code sessions inside WSL (Windows Subsystem for Linux) start out unavailable. The presence of `C:\Program Files\ClaudeCode\managed-settings.json` is one signal that triggers this default. Allowing the sessions takes Claude Desktop v1.19367.0 or later and a registry write with administrator privileges, since only HKLM counts and a per-user HKCU entry leaves the sessions off. The value to create under `HKLM\SOFTWARE\Policies\Claude`, as the `REG_SZ` string `false` or the `REG_DWORD` `0`, is named `disableWslSessions`.